`"Rate limit exceeded. Retry after 60 seconds."` is a model for the error text in a Claude API `tool_result` block. Its first sentence states what went wrong with the client tool, and its second states what Claude should try next. Those two parts supply the context Claude needs to recover or adapt without guessing, which a generic string like `"failed"` does not.

```json
{
  "type": "tool_result",
  "tool_use_id": "toolu_01A09q90qw90lq917835lq9",
  "content": "Rate limit exceeded. Retry after 60 seconds.",
  "is_error": true
}
```